Gareth, an engineering manager who also administers his company's Claude organization, found a build summary posted in a channel overnight. The developer whose name was on it had approved nothing.

This can happen with the Teams write tools of Claude's Microsoft 365 connector. If an admin sets one of these tools to Always allow, Claude may use it without asking anyone first in two settings: "Automatically approve" mode, and some scheduled tasks, such as a cloud scheduled task set to "Automatically approve" or a Claude Code routine. These settings differ from ordinary chat and Cowork use, where Claude asks by default before sending a Teams chat message or posting or replying in a channel. Gareth should check which Teams tools he set to Always allow and whether the developer runs such a task.